**Worked example: one pull request under mandatory agent review**

Suppose a team adopts the fifth project in Anthropic's "Seven security projects for defenders to start now," which requires AI security review and threat modeling on every change.

*Getting started.* The team takes the last 10 vulnerabilities found in its own code and runs an agent's review against the pull requests that introduced them. The number caught shows how much of that work a required review could have prevented. The review then runs in advisory mode on a few repositories and is tuned until developers trust the findings. After that it becomes a required check, with a logged path for exceptions.

*The threat model.* One repository has no threat model, so the team uses the Claude Security plugin (beta), which can read the code and draft a version for the team to review. The document is kept in the repository.

*The pull request.* A coding agent opens a change that adds a dependency. The review applies, because the post makes it mandatory on every pull request, including ones that other agents write and ones that touch infrastructure as code or pipeline configuration. The reviewing agent compares the change with the threat model. A new dependency is one of four things it can flag when the model doesn't cover them, alongside a new entry point, data flow, or trust boundary. It drafts an update, the author approves it, and the update lands in the same pull request.

*Later upgrades.* For routine updates to that dependency, the team follows the post's patching advice. It pins the version, waits a reasonable period before taking a new release so that a compromised package isn't shipped automatically, and runs a Software Composition Analysis (SCA) scan for known risks before upgrading.